A developer looking for the documentation of an official Model Context Protocol (MCP) SDK can place a language prefix before `.sdk.modelcontextprotocol.io`. The prefixes `csharp`, `go`, `rust`, `ruby`, `java`, `php` and `kotlin` lead to those languages' sites, as in go.sdk.modelcontextprotocol.io. Two languages are abbreviated: Python is at py.sdk.modelcontextprotocol.io and TypeScript at ts.sdk.modelcontextprotocol.io. No such site is listed for Swift as of the 2026-07-28 MCP documentation, where the only link for that SDK is the GitHub repository modelcontextprotocol/swift-sdk.